**Example `permissions.deny` list for build artifacts and vendored code**

`permissions.deny` in a Claude Code `.claude/settings.json` can hold `Read` rules that block build output, generated files, and vendored code:

```json
{
  "permissions": {
    "deny": [
      "Read(./**/dist/**/*)",
      "Read(./**/build/**/*)",
      "Read(./**/*.generated.*)",
      "Read(./**/vendor/**/*)"
    ]
  }
}
```

The three directory patterns end with `/**/*` instead of `/**`. That ending covers everything inside the directory but not the directory itself, so Claude can still list it or change into it, for example with `ls dist` or `cd build`.